A freight company's intake service pulls addresses and weights out of emails, and it guarantees a structured result by making the model call one particular tool every time. After the team changes the model ID from `claude-opus-5` to `claude-fable-5-2`, each extraction request fails with a 400 error.

The cause is forced tool choice. Claude Opus 5 accepts `tool_choice` values `any` and `tool` in the Messages API, and Claude Fable 5.2 rejects both. The same error appears when moving from `claude-mythos-5` to `claude-mythos-5-2`.

There are two replacements. The first is `tool_choice` set to `{type: "auto"}`, an explicit instruction telling the model to call the tool, and `strict: true` on the tool definitions. The second is JSON outputs, a form of structured outputs. In an organization with customer-managed encryption keys, neither strict tools nor JSON outputs are available on these two models, so validation moves into application code.